**Why `review-crew / people` is a guard against mistakes**

The pull request review crew (`pr-review-crew` in Anthropic's claude-quickstarts repository) is a group of Claude agents that reviews pull requests in GitHub Actions. In enforce mode it sets a check named `review-crew / people`, which counts human approvals. GitHub's own required-approval count is set to 0 so that this check can ask for a different number on each pull request.

With GitHub Actions as the check's source, the arrangement protects against honest mistakes and no more. The reason lies in how GitHub handles check runs. A person cannot create or edit one, because that ability belongs to apps alone. All workflows in a repository, however, act as one and the same GitHub Actions app. Anyone able to push a branch can therefore add a workflow that sets `review-crew / people` on any pull request, and workflow runs from a fork can set it on the fork's own commits. The crew's CI README draws the conclusion directly: while GitHub's count is 0, a person determined to skip review is able to.

The quickstart's answer is the hard gate. Copying `ci/gate.yml` into `.github/workflows/` is the first step in moving the check away from the shared Actions app and onto a GitHub App that the repository owner makes and installs.

A second point of trust concerns the number itself. For low- and medium-risk changes, the count of approvals needed is read from the crew's report, and that report is written by the job that ran the pull request's code in the sandbox. For this reason the README tells users to keep the sandbox on.